In Claude for Financial Services (anthropics/financial-services), the address `https://kfinance.kensho.com/integrations/mcp` is the MCP connector for S&P Global, and `https://vast-mcp.blueskyapi.com/mtnewswires` is the one for MT Newswires. The endpoint `https://api.moodys.com/genai-ready-data/m1/mcp` connects to Moody's, while `https://mcp.factset.com/mcp` serves FactSet. Finally, `https://mcp.morningstar.com/mcp` belongs to Morningstar and `https://mcp.daloopa.com/server/mcp` belongs to Daloopa. Reaching any of these may depend on holding a subscription or API key from that provider.